Keeping a long run of captions in the owner's voice starts with choosing 2–3 voice markers from the brief, short descriptions of tone such as "casual, friendly, uses light humor", before any drafting begins. The first draft caption then serves as a reference that Claude reads again ahead of every new caption. Should the owner say that a caption sounds off, Claude goes back over it and flags it as the recalibration point for the drafts still to come. These instructions come from canva-creator, a skill in Anthropic's Small Business plugin (anthropics/knowledge-work-plugins repository), as its remedy for caption voice drift.